The head of an employment law group watched the commercial team spend effort automating its contract review and wonders whether her group must start from nothing. Anthropic's adoption roadmap in "Claude for the legal industry" suggests otherwise. It says Claude skills, the encoded workflows teams build, begin compounding across teams over time, because a skill built for one practice area can be adapted for another when their work shares structure. Its example matches her case: a commercial contract review workflow and an employment contract review workflow share most of their structure. Her group can adapt the commercial team's skill. The guide adds that adding a second practice group usually goes faster than the first, and the firm's skill library grows.